Keeping a persistent connection under control, coping with network failures, reconnecting, and bringing state back in sync after a disconnect were all jobs for the author of a Model Context Protocol (MCP) client under the stateful model. The code for these jobs is complex. This client-side burden is one of the problems recorded in SEP-2575, "Make MCP Stateless" (created 2025-06-18), as motivation for removing the initialization handshake that establishes session state.